**One of my customers gave me the ARN of their AWS KMS key. I figured I'd register it now and link it to their account afterward. Will that work?**

No, the link has to be made at creation. With the Claude API's beta Create External Key endpoint (`POST /v1/organizations/external_keys`), describe the key in `provider_config` and bind it with `user_profile_id`, the ID of the user profile that represents this customer:

```json
{
  "provider_config": {
    "kms_arn": "arn:aws:kms:us-east-1:111122223333:key/abcd1234-5678-90ab-cdef-000011112222",
    "type": "aws"
  },
  "user_profile_id": "uprof_01SDCCSbTxrXDpWc1phhtcfK"
}
```

The binding can't be changed later, and a bound key can only be attached to a Workspace with the same user profile. A key created without the ID can't gain one afterward and can't be attached to a Workspace that has a user profile. Omit the field only for your organization's own key, never a customer's.